House rules for a trivia-night host app are collected as a list of general-purpose content blocks in C#, then assigned as the body of the instruction message sent to Claude. With `Anthropic` v13 (Claude API version `2026-10-21`) that assignment fails to compile.

System messages now have a content class separate from the one for user and assistant messages:

- `SystemMessageParamContent` holds a string or a list of `TextBlockParam`.
- `BetaSystemMessageParamContent`, for the beta types, holds a string or a list of `SystemMessageContentBlock`.

A `List<ContentBlockParam>` or a `List<BetaContentBlockParam>` no longer converts to the system content class. The fix is to change the list's element type, or to join the rules into one string:

```csharp
// v12
List<ContentBlockParam> houseRules;

// v13
List<TextBlockParam> houseRules;
```

In beta code, the element type becomes `SystemMessageContentBlock`.